To choose exactly which earlier sub-skill a scaffold for below-level math students should build on, Claude can turn to learning components, the smaller sub-skills into which a standard is divided. It takes them from the nearest Common Core (CCSS) prerequisite, which may be one standard or several, and offers that prerequisite as a proxy since the teacher's own framework lacks an exact equivalent. Anthropic's `k12-lesson-differentiation` skill calls this the partial match step in its `references/math.md` file.